`slch_` and `slws_` IDs are the identifiers that the Claude Tag API (beta, Claude Enterprise organizations only) gives to Slack channels and workspaces. They change in exactly two situations. The first is removal, in which the channel or workspace is removed and later set up again. The second is replacement, in which someone sets a channel up again in claude.ai while read-only mode is off, an action that can replace the channel's record. After either one, a request that uses the former ID gets `404`.